An analyst at an online retailer opens his dashboard to thousands of unresolved security flaws. His team has already dealt with those known to be under attack, and he needs a defensible way to order everything that remains.

Anthropic recommends the Exploit Prediction Scoring System (EPSS) for this job in "Preparing your security program for AI-accelerated offense." EPSS gives the probability that a given Common Vulnerability and Exposure (CVE) will be exploited in the next 30 days, and the figure is updated daily.

The order Anthropic advises has two steps. First, patch the CISA Known Exploited Vulnerabilities (KEV) list, which covers flaws confirmed to be under active exploitation. Then patch everything above an EPSS threshold that the team chooses. Anthropic says this approach helps turn thousands of open CVEs into a manageable queue.